Visitors at a natural history museum chat with a guide app whose opening request contains a long exhibit catalog and a few sample exchanges. Later turns upload only the newest question, and the developer wonders whether the cache markers from that opening request still count, and whether one can be shifted afterward.

The app uses message threads, a Messages API beta (header `message-threads-2026-08-12`) that starts with a create request and proceeds with continue requests. A `cache_control` breakpoint sent on the create request keeps working on every later turn when it sits on `tools`, on `system`, or on a message block before the last one. A marker on the catalog in `system` therefore needs sending only once.

Shifting or deleting a breakpoint is impossible once it is sent, since a continue request can't send an earlier message again. The developer should settle the placement before creating the thread.